**Finding joins, removals and role changes in the compliance feed**

Three kinds of event share one activity type in Anthropic's Compliance API: a user is added to the organization, a user is removed from it, or a user's role inside it changes. An administrator who wants to see when someone entered or left the organization can look under the role activity, `claude_user_role_updated`:

```
GET /v1/compliance/activities?activity_types[]=claude_user_role_updated
```